**Q: I assumed the only sign that my Gmail connector in Claude Tag was live would be on the admin settings page. Can I see it from a channel?**

Yes. In a channel where the connector is on, start a new thread and send `@Claude what can you access from this channel?`. Once the connector is live, Gmail appears in the list that Claude returns. Google Drive and Google Calendar behave the same way: each shows up in that list when its Claude Tag connector is live.

Treat the listing as the first of two checks. To confirm that the connector works, stay in that thread and ask Claude to read something from the service.